**The approval dialog and `dialogExpiry`**

The approval dialog opens in an interactive Claude Code terminal session when the inbound default (the rules used when no `crossSessionInbound` value applies) holds a message from another session. It shows the sender and a preview. **Approve** delivers that one message to Claude. **Deny** drops it, and so does dismissing the dialog. If nobody answers before the `dialogExpiry` deadline, which defaults to five minutes, Claude Code closes the dialog and drops the message.